**One score cannot show whether the feature ran**

After an edit that encourages a Claude-powered agent to call a tool, the eval score reports on the outcome but says nothing direct about whether the tool was called. Hill-climbing with `/claude-api hillclimb` therefore keeps two columns. The score covers whether the change helped. The other column counts the mechanism firing, such as tool calls, memory writes or artifacts produced, and serves as the leading indicator of engagement.